When a Telegram channel needs to announce something, such as a product update, a service launch, a reminder about an event or a breaking operational notice, the post can be written fresh or reworked from a draft using dated, verified facts. In the Claude marketplace plugin Telegram Posts Skills - Automations.app, the skill listed for drafting or improving these channel announcements is `telegram-channel-announcement`.